Support staff at an escape-room franchise paste an identifier into a lookup box and expect to see that one record. The tool's role can already browse lists on Claude Platform on AWS, but opening an individual entry is rejected.

Fetching one resource by ID is authorized by a singular `Get` IAM action in the `aws-external-anthropic` namespace, separate from the plural `List` action:

```text
GET /v1/models/{id}                       GetModel
GET /v1/user_profiles/{id}                GetUserProfile
GET /v1/agents/{id}                       GetAgent
GET /v1/sessions/{id}                     GetSession
GET /v1/organizations/workspaces/{id}     GetWorkspace
GET /v1/organizations/external_keys/{id}  GetKey
```

The developer grants whichever of these the lookup box supports. In CloudTrail the six split into two groups. `GetWorkspace` and `GetKey` are Management events, meaning control-plane operations. `GetModel`, `GetUserProfile`, `GetAgent` and `GetSession` are Data events, the class for data-plane operations.